A freelance web developer wraps his build command in a sandbox for the first time and finds that it cannot download anything. He wonders whether he has broken the setup.

With Anthropic Sandbox Runtime (`srt`), this is the intended starting point. The tool follows a secure-by-default philosophy tailored to common developer use cases: processes start with minimal access, and the user explicitly opens only the holes that are needed. By default all network access is denied, and write access has to be granted path by path. The developer's next step is to work out what the build actually needs and allow exactly that in `~/.srt-settings.json`, adding the required domains to `allowedDomains` under `network` and the required paths, such as `.`, to `allowWrite` under `filesystem`.